**Decision guide: is a single-command Claude Code plugin enough?**

The plugin-structure skill, part of the plugin-dev plugin in the anthropics/claude-plugins-official repository, provides three example plugins. The simplest possible one is minimal-plugin.md, whose sample plugin, hello-world, has one command and nothing more. This guide covers when the skill recommends that pattern and what it says to add when more functionality is wanted.

**Choose the minimal pattern for any of these four cases:**

- You are building a quick prototype.
- The plugin is a single-purpose utility.
- You are learning plugin development.
- The plugin is an internal team tool with one specific function.

**Know what the pattern includes.** The sample uses no scripts, hooks or external resources, so it has no dependencies. Its command is located through auto-discovery, meaning that Claude Code automatically finds a markdown command file placed in the plugin's `commands/` directory.

**Extend the plugin when the need grows.** The example pairs each kind of addition with a place in the plugin:

| If the plugin needs | Then |
|---|---|
| More commands | Create more `.md` files in `commands/` |
| Metadata | Update `plugin.json`, the plugin's manifest, with version, description and author |
| Agents | Create an `agents/` directory with agent definitions |
| Event handling | Create `hooks/hooks.json` |

A plugin that gains `hooks/hooks.json` has moved past the hello-world pattern in one respect, because the minimal sample contains no hooks.